The `retrieve` method on `client.beta.organization.claude_tag.bundles.targets` in the Python SDK takes the target ID as a positional argument and the Bundle ID as the keyword `bundle_id`. It returns one Bundle target, which records a Claude Tag Bundle attached to one Slack channel or workspace. The Claude Tag API is in beta and is available to Claude Enterprise organizations only.

```python
client = anthropic.Anthropic()

target = client.beta.organization.claude_tag.bundles.targets.retrieve(
    "btgt_011CZkZpBv9yQd6wKhAr8MnU1CZkZwPd5fSj8tMxUr3ZcH",
    bundle_id="capp_011CZkZjLP1cWxj5EtMmdgbq",
)

print(target.type)
```